A small bakery wholesaler's deploy script moves fresh files into place with `mv`. The developer wants to reuse it for the new certificate on the Docker host that connects Claude to the delivery orders server.

That script needs a change first. On a Docker Compose install of an MCP tunnel in Claude Enterprise, the proxy doesn't see a file that `mv` or `install` replaced, so renewal uses `cp`. From the install's deployment directory, she copies the new files over the old ones, replacing `/path/to` with the directory that holds them:

```bash
sudo cp /path/to/tls.key data/tls.key && sudo cp /path/to/tls.crt data/tls.crt
```

She does this only after the new server certificate passes its check, and she writes both files to each install. The proxy then loads the certificate with no restart.